**Q: We're a small team with almost nothing written down. Once the ai-governance-legal setup interview ends, what will Claude actually suggest we do?**

The cold-start-interview skill in the anthropics/claude-for-legal repository has Claude propose first tasks. One is triaging the use cases you mentioned in the interview, with a risk tier and an impact assessment checklist for each. Another is reviewing a vendor AI agreement in your queue against your positions. Two more depend on what you lack. With no impact assessment template, Claude offers to build one from scratch, which the skill puts at fifteen minutes. With no AI policy, Claude offers to draft one, reasoning that if something goes wrong without a written policy, you will be explaining your governance verbally.